An IT administrator is preparing a workstation so that colleagues can run the Skills Cookbook notebooks from anthropics/claude-cookbooks. He wants to know which settings are mandatory, and what to do if traffic goes through a proxy.

The guide `skills/CLAUDE.md` requires one variable in the `.env` file:

```bash
ANTHROPIC_API_KEY=your-api-key-here
```

A second variable is optional and meant for advanced examples, if a proxy is used:

```bash
ANTHROPIC_BASE_URL=https://api.anthropic.com  # If using proxy
```

To create the file, the guide copies the provided template with `cp .env.example .env` and then has the user edit `.env` to add their `ANTHROPIC_API_KEY`. Without a proxy, the administrator can leave `ANTHROPIC_BASE_URL` out, since the API key is the only required entry.